The finance lead at a small software company asks why their monitoring assistant costs money even on wake-ups where it does almost nothing. Tomasz, who built it, has to explain the fixed portion of the bill and reduce it.

According to Anthropic's guide "Building always-on agents", an agent loads its system prompt, tool definitions, and memory files before doing any work. This initial context "overhead" is included in every run, so Anthropic recommends keeping it lean and using prompt caching to lower costs.

What else gets loaded depends on the session, the transcript of messages and tool calls. A new session starts with only the overhead and the events that triggered the run. An existing session also brings back the messages and tool calls from its earlier runs. Tomasz can therefore trim those three items and cache what remains.